**Seeing unresolved policy gaps in regulatory-legal**

A compliance team wanting one view of everything flagged but not yet closed, across the whole portfolio and with an owner and a deadline attached, can get it from the regulatory-legal plugin in Anthropic's claude-for-legal repository. The gaps in question arise when regulatory changes are checked against the team's policy library. The plugin calls this view its open gaps tracker, and the command for it is:

```
/regulatory-legal:gaps
```